**Path names versus orchestration patterns in the Zoom plugin**

Someone building a Zoom chatbot with the partner-built Zoom plugin for Claude, from Anthropic's `knowledge-work-plugins` GitHub repository, has two places to look in the rest-api skill. Orchestration patterns belong to the `examples/` folder, which is not canonical for path names. Discovering which Zoom Chatbot API endpoints exist, with their methods and paths, calls for the inventory that says it is generated from the `paths` object of the official Zoom API Hub. That inventory is the reference file `chatbot.md`.